For a dependable list of denied tool calls, a TypeScript Agent SDK application should read `permission_denials` from the result message. For showing a denial in the interface at the moment it occurs, before the `is_error` tool result arrives, there is a separate system event covering calls that the permission system rejects with no interactive prompt. Claude Code sometimes records a denial without sending that event, so it cannot serve as the complete record. Its subtype is `"permission_denied"` and its type is `SDKPermissionDeniedMessage`.